**Security, documentation and privacy requirements for MCP connectors**

The requirements for every MCP connector submitted to Claude's Connectors Directory include security, documentation and privacy items. Under security, the connector meets Anthropic's security standards. Under documentation, it provides clear setup and usage instructions. Under privacy, local connectors must include privacy policies, and a missing or incomplete privacy policy results in immediate rejection. Tool annotations and OAuth 2.0 for authenticated services are required as well.